**Q: My understanding is that Zoom's classic `account:read:admin` scope only lists APIs for fetching things, nothing that changes settings. Correct?**

Correct. In the classic OAuth scopes reference shipped with the Zoom plugin in Anthropic's knowledge-work-plugins repository, `account:read:admin` is described as "View account info", and all seven of its associated APIs are get operations:

- Get account settings
- Get locked settings
- Get indicators settings
- Get indicators settings [Deprecated]
- Get an account's webinar registration settings
- Get account's managed domains
- Get account's trusted domains

The indicators settings API appears twice because the reference lists both a plain entry and a version marked deprecated.